**Is the browser console a required part of the self-hosted Claude Managed Agents quickstart?**

*My first session worked through the `ant` CLI on the Docker Compose stack. Must I do the console part too, and what would it take?*

You can skip it. Trying the console, the web interface on your own server, is optional in the Docker Compose quickstart for self-hosted Claude Managed Agents. If you do want it, the console needs single sign-on. The release includes a mock sign-in provider for trying it out, and you restart the stack with that provider. Port 8080 on your machine has to be free. Use throwaway data only, because the mock provider gives an administrator's token to anyone who reaches it.